Webhook retries in Claude Managed Agents (beta) are limited to three delivery attempts for each endpoint and event, spaced by jittered exponential backoff between 5 and 120 seconds. A response that triggers auto-disable of the endpoint is never retried. Once the final attempt fails, Anthropic drops the event: it isn't queued for later, and nothing tells you it was lost. Since webhooks aren't a durable log, seeing every transition means reconciling by listing or fetching the resource through the API.